**Unclean hands template (claim-chart skill)**

Unclean hands appears as an equitable defense in the claim-chart skill's element templates, part of Anthropic's claude-for-legal repository. The entry gives three baseline elements: inequitable or wrongful conduct by the plaintiff, conduct directly related to the subject of the claim, and prejudice to the defendant. The list is a starting point for mapping evidence, and the jurisdiction's controlling law overrides it.